**I heard Caps Lock starts dictation in Claude Desktop on Mac, but pressing it just gives me capital letters. Is it broken?**

Probably not; the shortcut is likely still off. Voice dictation is part of quick entry, the Claude Desktop feature for reaching Claude from any app, and its shortcut is optional. It's disabled by default because, once on, it takes over your Caps Lock key. To enable it, check **Turn on shortcut** in the voice dictation prompt and click "Continue." After that, you manage it in **Settings > Desktop app** (or **Settings > System**, under **This computer**, in the older Settings layout). Check your system version too, since voice dictation requires macOS 14 or later.